**Showing credit for retrieved articles**

A gardening newsletter app has two features built on articles that Claude retrieves. A chat screen displays Claude's answers unchanged, and a weekly digest blends those answers with text by staff writers. The designer asks whether attribution links are needed in both places.

Anthropic's guidance for the Claude API's web fetch tool separates these cases. Output shown directly to end users, as on the chat screen, should include citations to the original material. Output that is modified before display is handled differently. Modification includes reprocessing it or combining it with your own material, as the digest does, and there citations are displayed as appropriate based on consultation with your legal team.

Web fetch citations are disabled by default, so the chat feature needs `"citations": {"enabled": true}` in its tool definition to let Claude cite passages from fetched documents.